**`/law-student:case-brief [case]`**

`/law-student:case-brief [case]` is the case-briefing skill of the Law Student Plugin in Anthropic's claude-for-legal repository. It supplies a template in the student's preferred format and pushes back on what the student wrote, but it does not brief the case. This holds in both learning styles, drill-me and explain-to-me. If the student pastes the case text, the skill can extract the court's own language into the template's slots, which the README treats as pointing at the original text rather than writing for the student.

```
/law-student:case-brief [case]
```